**Omit from the retry, retain in the history**

Some content has to be absent from a fallback request yet stay in the conversation your application saves. Picture Claude Sonnet 5.6 declining a request whose `messages` include a `system` message, followed by your own retry on the older Sonnet model. That retry excludes the message and also carries no fallback credit token. The cause is that `system` messages within `messages` aren't supported by Claude Sonnet 5.